An IT lead whose engineers each use a different AI assistant wants to see how another organization settled on one. At Mid-Ohio Food Collective, the Ohio food bank behind the FreshTrak platform, engineers tried several AI tools. Over the six months before Anthropic's case study, most of the organization settled on Claude. The deciding moment was a task drawn from real work: adapting FreshTrak to another state's rules, which had always been done by hand. Given the full FreshTrak codebase and a new state's regulations, Claude Code produced a working, tested implementation that respected how the platform was already built. Nick Davis, the Chief Innovation Officer, gave his assessment: "Other tools could write a function," he said. "Claude understood the whole system."